A developer polishing a Claude-powered podcast summarizer swaps a single adjective in the prompt, runs the full eval, and keeps the edit because the score ticked up. The next tiny edit ticks down and is reverted. Several rounds later he has learned nothing about the app.

His changes are too small to see. An eval has a noise floor, the range of score variation that arises by chance. In hill-climbing, where each round changes the app and reruns a fixed eval, a change whose best-case gain sits inside that floor is kept or reverted largely by luck. A string of them spends full eval passes without producing knowledge.

Before launching another round, he estimates the most that a candidate change could gain and compares it with the noise floor. Passes go to changes whose best case would clear it.